Before taking on a client's aging codebase, freelance consultant Ingrid wants an agent to survey it and report on its structure. She has not been asked to change anything, so the agent should look and leave the files alone.

For read-only analysis, the Claude Agent SDK tool set is `Read`, `Glob` and `Grep`. Where Ingrid puts those three names matters. Passing the set as the `tools` option limits the agent's built-in tools to exactly that set, which is the result she wants.

Listing the same names in `allowedTools` (TypeScript) or `allowed_tools` (Python) does something else. It pre-approves those three tools, and the agent can still call the others, such as `Edit` or `Bash`, subject to the permission mode. An agent configured only that way is not restricted to reading.